**If a policy still references the old `http://` issuer after we go HTTPS, we'll get an error and notice, won't we? Self-hosted Claude Managed Agents, upgrading from 0.17.0.**

Not for deny rules. A deny rule that lacks the HTTPS URL silently stops applying. Before you change the provider's `iss` claim and the server's `issuer_url`, add the HTTPS URL to every rule in your other services that matches the issuer's URL. Check four places:

- the rules and grants of your own authorization service
- rules on the `actor_iss` claim of agent tokens
- rules on headers that you fill with `from: creator_issuer`
- rules on `principal.issuer` in callback requests for short-lived tokens

This applies when you upgrade from 0.17.0 or earlier with an `http://` issuer.